**Split panes from an ordinary terminal**

Running Claude Code in a terminal that is neither tmux nor iTerm2 still allows one pane per teammate in an experimental agent team, on macOS, Linux or WSL. The panes live in a tmux session of their own, and you view them from a second terminal using the command shown on the prompt's `View teammates` line. To get this, install tmux, change `teammateMode` in `~/.claude/settings.json` to `"tmux"`, and restart.

```json
{
  "teammateMode": "tmux"
}
```